**Troubleshooting Claude for Legal plugins**

The QUICKSTART.md in Anthropic's anthropics/claude-for-legal repository lists five common problems with the Claude for Legal plugins, each with a fix. In the commands below, `<plugin>` stands for a plugin name such as `privacy-legal`.

**"Command not found" after install.** Running `/plugin install <plugin>@claude-for-legal` does not make the plugin live by itself. Claude Code has to be closed and reopened, and this error means the restart was skipped.

**"Run setup first."** The setup interview hasn't been run. Run `/<plugin>:cold-start-interview` before any other command.

**Citations flagged `[verify]`.** No research tool is connected, so every cite comes from training data and not from a current database. In Claude Cowork, the desktop app, add CourtListener under Settings → Connectors. In Claude Code, the research MCP is already listed in the plugin's config, and an authorization prompt appears the first time a skill needs it.

**"I can't read [file]."** Most often the plugin was installed project-scoped, meaning for one project only, and the file sits outside the project folder. One fix is to move the file into that folder. The other is to reinstall at user scope, which covers all projects. Uninstall first, then run the install command from your home directory:

```
/plugin uninstall <plugin>
/plugin install <plugin>@claude-for-legal
```

**The plugin doesn't do the task you need.** Look for a better match with this command:

```
/legal-builder-hub:related-skills-surfacer
```

You can also check the plugin's README for "What this plugin does not do."